**Stopping subtasks from filling the main agent's context**

When a Claude Agent SDK agent runs for a long time, the tool calls and outputs of each subtask can crowd its context window. Handing that work to a subagent avoids the buildup: the main agent sees just the subagent's final response, and the transcript of the subtask never enters its context. Tool definitions are another cost, because each one occupies space. To give a subagent only the tools it truly requires, list them in the `tools` field of its `AgentDefinition`.